**Issuers**, a tab on the Workload identity page of the Claude Console, is where you edit an Anthropic federation issuer after creating it. Azure managed identity workloads need that edit. The **Connect workload** wizard's **Microsoft Entra** tile sets `max_jwt_lifetime_seconds` to `7500` and shows no field for changing it during creation. Complete the wizard, open the tab, edit the issuer and raise the value to `86400`, or make the same update through the Admin API. A leaked Entra token stays exchangeable longer at the higher value.